**`capability_rejected: thinking_signature`**

`capability_rejected: thinking_signature` is the token that an LLM gateway puts in a rewritten error message when its upstream provider rejects a thinking signature on a Claude Code request. Claude Code then recognizes the rejection and sends a single retry without the earlier thinking blocks. The token is for gateways that rewrite the upstream's error bodies. The alternative is to forward those bodies unmodified, which also lets Claude Code identify the error.